**Q: Was there a Claude referral giveaway back in 2025? When did it run, and did I have to pay to take part?**

Yes. The Claude 4 Invite Sweepstakes was a referral promotion run by Anthropic, PBC. Its entry period opened on May 22, 2025 at 9am ET and closed on June 4, 2025 at 9am ET. The Official Rules stated that no purchase was necessary to enter or to win, so paying for a subscription was not a condition. Entries came from referring new people to Claude.ai, and entrants still had to meet the eligibility rules on age, residence and holding a registered Claude.ai account.